**PHP port: resetting `onHold` in bulk seems simpler. Any harm?**

*Our Linked billing refresher flags a customer connection as held when its refresh token might already have been used. Once a suspension is over, I planned one update that clears the flag on every row.*

Filter that update. In the refresh pattern for Linked billing (Claude Platform OAuth, in beta), the end of a suspension releases a connection only when its hold reason is `invalid_grant`. A hold with any other reason stays. The reason `lost`, for example, marks a refresh that got no usable answer, and sending that refresh token again can end the customer's link.

In PHP the fields are `onHold` and `holdReason`, as in TypeScript and Java. Python uses `on_hold` and `hold_reason`, while C# and Go use `OnHold` and `HoldReason`.